**Exec form and double quotes for plugin paths**

Exec form is the way of writing a Claude Code hook command with an `args` field. In a plugin, it makes each substituted path, such as the value of `${CLAUDE_PLUGIN_ROOT}`, exactly one argument, and no quoting is needed. Shell-form hooks and monitor commands call for a different step: wrap the variable in double quotes, as in `"${CLAUDE_PLUGIN_ROOT}"`, so that a path containing spaces stays one word. Both techniques keep a substituted path a single argument.